An entry such as "Writing" on a list of AI tasks carries no useful information. An entry such as "drafted a client email explaining a project delay" names the actual piece of work and is informative. Specific descriptions of the second kind are what Claude Academy's AI Capabilities and Limitations course asks for when learners record their tasks in the exercise "Mapping Your Current AI Use".